**Q: The Claude for Manufacturing intake skill never infers tolerances, so a feature with no callout can't take the drawing's general tolerance either, right?**

It can. In `customer-inquiry-intake`, applying the drawing's stated general tolerance to a feature with no callout counts as reading, not inferring, and Claude must cite the note beside the feature. What is never done is assigning a tolerance from what is typical.

Claude is told to read the drawing callout by callout: every dimension and tolerance with its view and zone, the datums as the drawing identifies them, and every key characteristic by its label. Each `specs` entry records how it was read in `reading_basis`, set to `printed_callout`, `general_note`, `from_text` or `unreadable_flagged`.